**Two kinds of connectors in a Claude Tag channel**

Claude Tag (beta) works in Slack channels, and a beta feature that Anthropic announced in its Claude changelog on September 24, 2026 means two kinds of connectors can now be in play there. A connector is a link from Claude to a tool or account. One kind belongs to an individual user, and the other is attached to the channel by an admin.

| | Personal connectors | Admin-attached connectors |
|---|---|---|
| Where they come from | The user's own, such as their calendar, drive, or accounts in the CRM | An admin attaches them to the Slack channel |
| Use described in the announcement | A request that the owner makes in the channel | Scheduled routines keep using them |

Personal connectors are restricted to their owner. If one person's CRM accounts are available to Claude Tag for that person's requests, nobody else can use them.

The new feature did not move scheduled routines onto anyone's personal connectors. A routine that runs on a schedule continues with the connectors the admin attached to the channel.

The restriction on personal connectors covers who may use them, and it does not cover who may read the results. Anything Claude posts is visible to everyone in the channel, so an answer built from one user's drive can be read by all channel members once Claude posts it, while the drive connector stays that user's alone.